Diego is wiring a Kotlin assistant to a weather server for a sailing club. Claude's reply says which lookup it wants and with what coordinates, but he can't see how to get those arguments into a form the server call accepts.

In the Kotlin MCP (Model Context Protocol) client tutorial, each request arrives as a `ToolUseBlock`, here named `toolUse`. Its input is converted to a map with a `TypeReference`, then passed to the MCP `Client` (`mcp`):

```kotlin
val toolArgs = toolUse._input().convert(object : TypeReference<Map<String, JsonValue>>() {})

val result = mcp.callTool(
    name = toolUse.name(),
    arguments = toolArgs ?: emptyMap(),
)
```

The tool name comes straight from `toolUse.name()`, and a null conversion result is replaced by an empty map. Diego runs this for every tool requested in the turn. The client uses protocol version 2025-11-25, as supported by the latest stable Kotlin SDK, and does not connect to servers that accept only 2026-07-28.